**Which settings survive the move from live calls to bulk**

An astronomy club's website answers member questions about telescope photos live, using tools and a cached prompt. Its developer now wants to rerun the whole archive overnight at lower cost and intends to copy every setting that the Java editor's autocomplete offers.

The Message Batches API handles Messages API requests asynchronously at 50% of standard prices, and most features work there, including vision, tools and caching. The photos, tool definitions and cached prompt can stay.

Some things must be dropped. A batch request can't set `stream`, `speed`, `fallbacks` or `max_tokens: 0`. The restriction holds even where the Java SDK builder has a method for the setting, so autocomplete is no evidence of support. Batch requests also can't use async tools, meaning the wait tool or `status` on a `tool_result`.